# Worked example: matching a plugin eval report to its JSON

Suppose you run a three-case suite in Claude Code (v2.1.269 or later), both with the plugin and against the no-plugin baseline:

```bash
claude plugin eval . --ablation with-without --threshold 0.8
```

Imagine these made-up scores:

| Case | With plugin | Baseline | `Δ` |
| :- | :- | :- | :- |
| first | 1.0 | 0.5 | +0.5 |
| second | 1.0 | 0.5 | +0.5 |
| third | 0.5 | 0.5 | 0 |

The summary table, `aggregate-result.json` and `report.html` all render identical data, so these numbers can be traced in each.

**Per case.** In the JSON, `cases[].name` identifies the case, `cases[].aggregates.score` holds the mean of its with-arm run scores, and `cases[].aggregates.delta` holds with-arm minus without-arm. A case that ran only one arm, or whose arms aren't comparable, has no `delta`. In the report, each case card displays the same `Δ` and score, with a tick at 0.8. None of these cards has a red left edge, because that marks a negative `Δ` and the third case is merely flat.

**Across the suite.** The Suite score tile is the mean of the with-plugin case scores, about 0.83, and `aggregates.overallScore` reports the mean case score. Ablation Δ measures the distance from the baseline score, about +0.33. `aggregates.meanDelta`, the mean `Δ` across cases under the two-arm mode, works out to about 0.33 as well. Two cases reach the threshold, so the Cases tile counts two, `aggregates.casesPassed` is 2 and `aggregates.casesTotal` is 3.

**One tile needs more detail.** Perfect runs is the share of with-plugin runs where every grader passed, so it depends on individual runs and can't be read off the case averages.